Before moving a crop-planning advisor to Claude Sonnet 5.5, its maintainer wants to know which parts of the message-cleanup code could damage earlier reasoning. Claude Sonnet 5.5 has preserved thinking: the Claude API checks replayed `thinking` blocks against the conversation that produced them. Four ways of handling those blocks deserve a close read:

1. Filtering out `thinking` or `redacted_thinking` blocks.
2. Reordering them.
3. Storing their text truncated or re-wrapped. A modified thinking block is its own 400.
4. Retrying a 400 by stripping the blocks without recording that this happened.

For filtering and order, the kept blocks must form a contiguous window of the original sequence. Dropping from the front, the back or both is fine, while removing a block from the middle, or reordering, fails the block after the gap. The advisor's line-wrapping step for stored text falls under item 3.